The 16,384-token `max_tokens` setting (the Claude API's cap on one response) ended 85% of Claude Fable 5.2's attempts on Anthropic's internal repository tasks. Almost every turn finishes far below that size: given a higher cap, only 1.7% of the model's turns went past 16,384 tokens. The damage comes from those rare long turns, because a single turn that exceeds the cap ends the whole attempt.